**Songwriters who pick up the guitar between replies**

A lyric co-writing app on Claude Fable 5.2 sees musicians pause for several minutes to try a verse. Its developer needs the growing session to stay cheap to resume.

Claude Fable 5.1 and Claude Fable 5.2 read the prompt cache at 0.025x the input price, so refreshing it is inexpensive. When pauses run for minutes, keep the 5-minute cache warm with keep-alive requests (replays with `max_tokens: 0`). When pauses run toward an hour and few exceed it, use the 1-hour duration.

In Anthropic's tests on Fable 5.2, keep-alive requests cost about 4.5% to 19% less than the 1-hour cache, with 10% of turns paused and with a 6-minute pause before every turn. The 1-hour cache won only with a 45-minute pause before every turn, by about $0.12 USD on a session of 5 bug reports.